Kenji administers a Google Cloud project and has been asked to get zero data retention for Claude Code on Google Cloud's Agent Platform (formerly Vertex AI). The route is Claude Opus 5.5, and the order of steps matters:

1. If the project has Cyber Verification Program access, he consults the account team before changing either setting below.
2. He switches off data sharing and **Enable advanced AI capabilities** in each location in use. This covers Opus 5.5 and every other model the sessions use, such as auto mode's classifier model.
3. He asks the Anthropic account team to confirm that zero data retention is in effect in the project for all of those models.
4. Only after that confirmation does he set the model to `claude-opus-5-5`.

The model stays there until the account team confirms that the project can use Claude Opus 5.6 with zero data retention.